**Decision guide: plugin or plugin marketplace methods in the Anthropic TypeScript SDK**

Plugins and plugin marketplaces are separate resources in the Anthropic TypeScript SDK, found at `client.organization.plugins` and `client.organization.pluginMarketplaces`. The right method depends on the object and the task. Below, `{ ...params }` means the request's parameter object.

**To validate a marketplace**, choose between two methods on `pluginMarketplaces`. An archive goes to `validateArchive({ ...params })`, which is POST /v1/organizations/plugin_marketplaces/validate_archive. A repository goes to `validateRepository({ ...params })`, which is POST /v1/organizations/plugin_marketplaces/validate_repository. Either one returns a `PluginMarketplaceValidationReport`.

**To look up or change a marketplace**, pass its ID. `retrieve(marketplaceID, { ...params })` reads /v1/organizations/plugin_marketplaces/{marketplace_id} with GET, `update(marketplaceID, { ...params })` writes to it with POST, and both return a `PluginMarketplace`. To see the organization's marketplaces, call `list({ ...params })`, which returns a `PluginMarketplacesPageCursor` from GET /v1/organizations/plugin_marketplaces.

**To create or delete a marketplace**, the SDK lists no method.

**To create, read or change a plugin**, switch to `client.organization.plugins`. `create({ ...params })` is POST /v1/organizations/plugins, `retrieve(pluginID, { ...params })` is GET /v1/organizations/plugins/{plugin_id}, and `update(pluginID, { ...params })` is POST /v1/organizations/plugins/{plugin_id}. All three return a `Plugin`.

**To see a plugin's shares**, call `client.organization.plugins.shares.list(pluginID, { ...params })`. It fetches GET /v1/organizations/plugins/{plugin_id}/shares and returns a `PluginSharesPageCursor`. Listing is the only operation on shares, so code that looks for an add or remove method there will not find one.